**Pull request description: teach the turn runner about fallback with Resumable Messages**

*Context.* Our runner calls the Claude API with server-side fallback, where the request lists `fallbacks` and the API moves a refused turn to a fallback model. We now also enable Resumable Messages (beta, `resumption-2026-10-08`), which lets a paused turn be resumed with a token. Requests that enable it follow its own refusal rules at any `refusal` stop and whenever server-side fallback is in use. Where those rules disagree with the general refusal and fallback rules, they win, so the runner needed three changes.

*Change 1: stream assembly.* Any block that closes with `incomplete: true` is now dropped. The `fallback` block that follows reuses the dropped block's `index`, so the assembler frees that slot instead of treating the repeat as a bug. This path also covers tool use, since a refusal that happens inside a tool call can fall back.

*Change 2: resuming.* The old code rewrote `model` to whichever model had answered last. That rewrite is removed. A resuming request repeats the turn's `model` and `fallbacks` unchanged, and the model that paused picks the turn up again, including when that model is the fallback.

*Change 3: a refused resume.* Although `fallbacks` is still present, a resuming request doesn't fall back. If it is refused, the runner starts the turn again. One branch differs: for a turn that had paused at `pause_turn`, the runner first inspects `stop_details.resumption`, because a retry on another model might be possible there.

*Reviewers:* please look closely at the `index` reuse in the assembler.